A third of the cost and significantly improved intelligence were the reasons Anthropic gave for recommending Claude Opus 4.5 as the upgrade from a model retired on January 5, 2026. Researchers who still needed the older model could ask for continued API access through the External Researcher Access Program, and otherwise every request to it returns an error. The retired model was Claude Opus 3, ID `claude-3-opus-20240229`.